To choose a model for a family-history app that reconciles conflicting parish records, a developer sends identical requests to Claude Opus 5 and Claude Opus 5.6 and compares the answers. The test looks even, but neither request says how hard the model should think, and the Claude API defaults differ. Effort defaults to `medium` on Claude Opus 5.6, Claude Sonnet 5.6 and Claude Opus 5.5, while Claude Opus 5 defaults to `high`.

On those three always-thinking models, `output_config.effort` is the control for thinking depth. A thinking budget or `thinking: { type: "disabled" }` returns a 400 there. Naming the effort in both TypeScript requests puts the two models on the same setting:

```typescript
const response = await client.messages.create({
  model: "claude-opus-5-6",
  max_tokens: 16000,
  output_config: { effort: "high" },
  messages: [{ role: "user", content: "Which baptism date fits these records?" }],
});
```